Consolidating into one S3 bucket may look tidy for a company that uses Enterprise Frontier Safeguards on Amazon Bedrock and is also connecting storage in the Claude Console. Don't combine them. The Bedrock setup needs to stay out of the bucket you create, with its KMS key, for customer-owned storage, the beta EFS feature that keeps Sealed Safety Data in your cloud account.